Outdated price sheets keep turning up in Claude conversations at a furniture retailer on Claude Enterprise. The developer's screening server sees what salespeople type, yet the stale numbers arrive in uploaded spreadsheets that it has never been asked to judge.

That server is the retailer's AI security server for Inference hooks, a feature limited to Claude Enterprise organizations that holds content for an allow or deny verdict. By default it checks prompts and tool calls. File checks, a capability in beta, extend Inference hooks to uploaded files and their Microsoft Purview sensitivity labels (MIP labels). An Owner or Primary owner turns them on in the Inference hooks setup.

Failed file checks count toward the same circuit breaker as other checks, and a trip stops checks of every kind. With **Send file content** on, the server should accept the full request size; if it can't, lower **Largest file size (MB)**.